Sixteen "get" tools make up two thirds of a 24-tool set that Claude uses to read accounting data. Names referring to customers, suppliers and products are `get_customer`, `get_customer_invoice`, `get_supplier`, `get_supplier_invoice`, `get_supplier_payment` and `get_product`. Those naming bookkeeping records are `get_entry`, `get_journal`, `get_ledger_account` and `get_transaction`. Reports and returns appear in `get_financial_report`, `get_tax_returns` and `get_vat_returns`, and the remaining three are `get_company`, `get_context` and `get_changelog`. The set belongs to the Pennylane connector for Claude.